**Where do the rarely needed, advanced instructions belong in an Agent Skill? I don't want to delete them, but most users never hit those cases.**

Put them in linked files and keep the basics in `SKILL.md`, the main instructions file. This is the conditional details pattern. Anthropic's DOCX example shows it:

```markdown
# DOCX Processing

## Creating documents

Use docx-js for new documents. See [DOCX-JS.md](DOCX-JS.md).

## Editing documents

For simple edits, modify the XML directly.

**For tracked changes**: See [REDLINING.md](REDLINING.md)
**For OOXML details**: See [OOXML.md](OOXML.md)
```

New documents are made with docx-js, with more in `DOCX-JS.md`, and simple edits change the XML directly. Claude opens `REDLINING.md` for tracked changes, or `OOXML.md` for OOXML details, only when the user needs those features. Each bold label states the condition under which its link applies.